A release manager wants one overview table of her Python agent's work: every job, its state, who has it, and what it is waiting on. She has been piecing the table together from individual create and update events.

In the Claude Agent SDK for Python, the `TaskList` tool's output matches that table. Its input is empty (`{}`), and it returns a `tasks` list:

```python
{
    "tasks": [
        {
            "id": str,
            "subject": str,
            "status": Literal["pending", "in_progress", "completed"],
            "owner": str | None,
            "blockedBy": list[str],
        }
    ],
}
```

Because `owner` can be None, that column needs a placeholder. The entries have no `description` or `blocks` key; the `TaskGet` tool returns those for one task. In Claude Code v2.1.268 and later, models other than Claude Opus 4.7, Claude Sonnet 4.6, Claude Haiku 4.5, and earlier ones get `TaskList` only by opting in.